"Latency Optimization on the Claude API" is a Claude Cookbook notebook published on November 2, 2026. It shows how to find the fastest agent configuration that still meets an accuracy bar, and it does so by testing each of the Claude API's latency levers on a real eval. The notebook treats optimizing an LLM workload as a balance among quality, cost, and latency. Most Claude cookbooks cover output quality and the cost optimization cookbook covers spend, so this notebook fills in the third dimension, which is speed.